A property management firm's tenant email sorter still runs on Claude Opus 4.5 through Azure. Its maintainer sees the model marked as deprecated and wonders whether Anthropic's calendar counts for a model reached through Microsoft.

It does. Anthropic's model deprecations information, which defines lifecycle terms such as Deprecated and Retired, gives dates that apply to Claude in Microsoft Foundry. One exception exists: Foundry can have its own date for a particular model, and in that case Anthropic's deprecation history states it.

To plan the upgrade, the maintainer looks up Claude Opus 4.5 (default deployment name `claude-opus-4-5`) in the model deprecation dates, then checks the deprecation history for a Foundry-specific date. If one is listed, it is the date to schedule around. Otherwise, the general date holds for the Foundry deployment.